**Reading an artifact's upload by the address on its page**

An uploaded file can be read in Claude Code by giving the address displayed on the artifact's page. A request written in some other form fails, and in most such cases the message advises reading a single upload per call, identified by its id. Support for the displayed address was added to the Artifact tool on November 17, 2026, in Claude Code 2.1.327.